`accepted` and `rejected` are the two statuses that record the Core Maintainer decision on a Model Context Protocol (MCP) Specification Enhancement Proposal (SEP). The sponsor, who acts on behalf of the sponsoring group, sets one of them after the Core Maintainers decide. `accepted` means the SEP is approved but unfinished: it is still awaiting its specification text, its reference implementation and conformance. `rejected` means the Core Maintainers declined the proposal.